# Tuning the Accounting Email Listener: questions and answers

These answers concern `accounting_email_listener.py`, the Python script in the email-agent demo of anthropics/claude-agent-sdk-demos that puts a 'finance' label on accounting emails in Gmail.

**Which words trigger a match, and can I add my own?**
Built-in terms include audit, purchase order, reimbursement, financial statement, payroll, tax, budget, expense, bill, payment, receipt and invoice. Add your own to the `ACCOUNTING_KEYWORDS` list in the script.

**Five minutes between checks is too frequent. What do I edit?**
Pass a different `check_interval_minutes` value. For a check every 10 minutes:

```python
listener.run_continuous(check_interval_minutes=10)
```

**How can I see what it is doing?**
Watch the console. The listener prints how many accounting-related emails it found, lists each labeled message by subject and sender, and says when it will check again.

**It runs but labels nothing. Why?**
The messages may lack the keywords, the Gmail API permissions may need verifying, or the mail may be older than the search window, whose default is the last 7 days.

**What helps with rate limits?**
A different setting from the check interval. The script waits 0.5 seconds between labeling operations, and you increase that delay in the `run_once()` method. API quotas are visible in Google Cloud Console.

**How do I shut it down?**
Press `Ctrl+C`. The stop is graceful, and the total count of processed emails is displayed before exit.